# How to remove test skills from a Claude API workspace

Custom skills are packages of your own expertise that you upload through the Claude API's Skills API. They are workspace-specific, so every experiment you upload stays among the workspace's other custom skills until someone deletes it. The Claude Cookbook notebook "Building Custom Skills for Claude" (published October 15, 2025, written for the Anthropic Python SDK) handles this with a function called `review_and_cleanup_skills(client, dry_run=True)`. It relies on two helpers that the notebook defines for itself, `list_custom_skills` and `delete_skill`.

**1. Fetch the inventory.** Each entry that `list_custom_skills(client)` returns has four fields: `skill_id`, `display_name`, `latest_version_id` and `created_at`.

**2. Separate your skills from the rest.** The function compares each `display_name` with a fixed list.

```python
all_skills = list_custom_skills(client)
notebook_skill_names = [
    "Financial Ratio Analyzer",
    "Corporate Brand Guidelines",
    "Financial Modeling Suite",
]
notebook_skills = []
other_skills = []
for skill in all_skills:
    if skill["display_name"] in notebook_skill_names:
        notebook_skills.append(skill)
    else:
        other_skills.append(skill)
```

Skills in `other_skills` are printed in the report and never deleted.

**3. Preview.** The default is a dry run, which names the skills that would go and removes nothing.

```python
cleanup_summary = review_and_cleanup_skills(client, dry_run=True)
```

**4. Delete once the preview looks right.**

```python
review_and_cleanup_skills(client, dry_run=False)
```

With `dry_run=False`, the function calls `delete_skill(client, skill["skill_id"])` on each matched skill. The removal is permanent, and the notebook ships this last line commented out. A closing message reports how many of the matched skills were deleted successfully.